**Two expiry fields came back from my Claude token refresh. Which is which, and does the clock reset each time?**

In a Claude Platform Linked billing refresh response (Claude Platform OAuth, beta), both fields are lifetimes measured in seconds. `expires_in` applies to the new access token, and `refresh_token_expires_in` applies to the new refresh token. The refresh token's clock doesn't reset. Its limit is at most 1 year, counted from the code exchange that returned the customer's tokens when you linked them, and no refresh pushes that limit further out, even though each one hands you a new refresh token. Track the expiry for every customer and link the customer again before the refresh token runs out.